**My teammates leave piles of comments on our Canva files, and working through them by hand takes ages. Can Claude help with that?**

It can, with the Canva plugin from the Claude plugin marketplace. You can ask it to read the comment threads on a Canva design and apply the suggested changes automatically. Implementing comment feedback is one of the plugin's six specialized skills. The plugin's listing also says that all edits go through a preview-and-approve flow before being committed, so you keep control over what lands in the design. A connection to the Canva MCP server is required.